Priya, a freelance web developer, hand-edited a settings file in her home folder one evening. The next morning she ran `claude import`, and it stopped immediately:

```text
Could not read Claude Code config — run `claude` with no arguments to recover it.
```

The file behind this message is `~/.claude.json`, where Claude Code keeps account details and per-project state. `claude import` reads it to check availability. When the file can't be parsed, the subcommand has no recovery dialog to show, unlike an interactive Claude Code session, so it exits with code 1.

Before v2.1.222, running `claude import` with an unreadable config file opened an interactive session instead, and that session's recovery dialog dealt with the file. On current versions Priya starts `claude` with no arguments to reach that dialog herself, then reruns `claude import`.